A public-facing support chatbot built on Claude needs a defense against people who deliberately push it toward inappropriate content by exploiting vulnerabilities in the model. Validating input is one defense, and running harmlessness screens is another. Applying methods like these to block such exploitation is the guardrail called jailbreak mitigation.